**Q: Any known recipe for highlighting Claude's cited passages inside the PDF itself?**

Yes. The Claude Cookbook citations notebook pairs Claude (`claude-sonnet-5-5`) with PyMuPDF, installed as `pymupdf` and imported in Python as `import fitz`, to create a new annotated PDF. The library is needed because Claude API PDF citations return only page numbers as their location. In the code below, `response` is the result of `client.messages.create` for a PDF document with citations enabled, and the two paths name the input and output files:

```python
import fitz  # PyMuPDF

doc = fitz.open(pdf_path)
for content in response.content:
    if hasattr(content, "citations") and content.citations:
        for citation in content.citations:
            if citation.type == "page_location":
                text_to_find = citation.cited_text.replace("\u0002", "")
                start_page = citation.start_page_number - 1  # 0-based index
                end_page = citation.end_page_number - 2
                for page_num in range(start_page, end_page + 1):
                    page = doc[page_num]
                    for inst in page.search_for(text_to_find.strip()):
                        highlight = page.add_highlight_annot(inst)
                        highlight.set_colors({"stroke": (1, 1, 0)})  # yellow
                        highlight.update()
doc.save(output_pdf_path)
doc.close()
```